**Q: My cloud conversation is getting long. Which context commands can I use, and will clearing it kill my session?**

Clearing won't end it. In a Claude Code cloud session that isn't one of a project's threads, three commands handle context:

- `/context` displays what the context window holds right now.
- `/compact` condenses the conversation into a summary to free up room. You can add focus instructions if you want certain material preserved:

```
/compact keep the test output
```

- `/clear` begins a new conversation with an empty context while staying in the same cloud session.

A reasonable order is to check `/context` first, use `/compact` when you want to continue with a summary of earlier work, and use `/clear` when you'd like to start from nothing.